Setting `strict: true` on a tool isn't available with Claude Mythos or Claude Fable models in an organization that uses its own encryption key on Claude Platform. The setting is part of structured outputs, which are switched off for those models in organizations with CMEK (customer-managed encryption keys). Any other model is treated differently: whatever structured outputs keep at rest goes under the customer's key.